**When gathering CA fingerprints for a Claude Enterprise MCP tunnel, can I skip the stopped install and print just one per cluster?**

Neither shortcut is safe. Print the certificate authority (CA) fingerprint of every install of the tunnel, counting stopped installs and those that share a cluster or host with another. On Helm, use each install's own name and cluster context. On Docker Compose, use each install's own deployment directory.

Two cases affect what you see when an Owner compares the results with **Certificates** on the tunnel's page in claude.ai. An added host uses the CA of its first host. A forward proxy's CA isn't expected among the tunnel's certificates, so its absence is normal.